The quickest patch looks like a one-line edit. An agent for a catering-quotes app calls Claude from its sandbox with a key left by the agency that built it, and the developer plans to paste in the company's own key.

When migrating a `limited` cloud sandbox in Claude Managed Agents (beta), that swap should be avoided. Another organization's key should not be replaced with an API key or an access token from the session's organization, the one that runs the session. Calls that sandbox code makes with such a credential fall outside the agent's tool settings, approvals and budget, so none of those controls would govern them.

The call itself has to leave the sandbox. If the agent needs the result mid-session, it belongs in a narrow custom tool that the application runs and whose input it checks. Afterward, the agency's key gets removed.